The Admin API fields `healthy` (whether the latest check passed) and `last_checked_at` (when it ran) describe an Amazon S3 customer-owned storage bucket, your own bucket used with Enterprise Frontier Safeguards (beta). They are set when the bucket is activated, and when it passes Anthropic's check before being attached as `safeguards_storage`. On Claude Platform, Anthropic's daily check sets them as well whenever it reaches a result.